The Usage Reporting & Analytics use case in the Zoom plugin for Claude (`partner-built/zoom-plugin` in the `anthropics/knowledge-work-plugins` repository) covers exporting Zoom report data for business intelligence (BI) tools. It gives three JavaScript patterns. The first, `exportMeetingsToCSV`, writes meetings to a CSV file. The second, `exportToDataWarehouse`, sends JSON records to a data warehouse such as BigQuery or Snowflake. The third is a `node-cron` job that runs the warehouse export once a day.

```javascript
async function exportMeetingsToCSV(fromDate, toDate, outputPath) { /* ... */ }
async function exportToDataWarehouse(fromDate, toDate) { /* ... */ }
cron.schedule('0 1 * * *', async () => { /* ... */ });
```